Nothing mirrors what a Claude application handles more closely than the requests it has actually served. A record of those requests may sit in S3, in Datadog, in a database or behind a logging endpoint. Provided the owner agrees to their use and neither a retention rule nor PII stands in the way, these production transcripts and logs are the input source that `/claude-api build-eval` considers ahead of bug reports, hand-written examples and synthesized cases.